**Sorting exercise: which credential does each request carry?**

An app using Linked billing (Claude Platform OAuth, beta) has two credentials on hand: its operator service account, and a linked customer's OAuth access token, which can bill only that customer. Five requests are waiting.

1. **A chat turn on `/v1/messages` that the customer pays for.** Use the customer's token. With the Python SDK:

```python
import anthropic

client = anthropic.Anthropic(auth_token=customer_access_token)
message = client.messages.create(
    model="claude-opus-5-6",
    max_tokens=1024,
    messages=[{"role": "user", "content": "Draft a reply to this email"}],
)
```

   If the token lookup came back empty, halt before constructing `client`. With a null token the SDK might pick up your own credential, and the charge would be yours.

2. **A raw HTTP call to `/v1/chat/completions` for the same customer.** Put the token in the `Authorization` header as a bearer token and send no `x-api-key`. Skip `anthropic-user-profile-id` and `billing_policy`; on this endpoint and on `/v1/messages`, the token is enough to bill the customer.

3. **A call to `/v1/messages/count_tokens` or a Models endpoint.** The customer's token is accepted here too. These, with the two endpoints above, are the complete list of places where it works.

4. **A request that uses billable code execution.** Send it as the operator service account. Such requests can't bill a customer.

5. **An internal test run that you fund, or a call to an endpoint outside the list.** Both go out as the operator service account.